**Q: I want a Managed Agents session to work on an open-source GitHub repo. Do I really have to supply an `authorization_token` for something that's public? I'm on the TypeScript SDK.**

No. Version 0.125.0 (2026-09-10) of the Anthropic TypeScript SDK added support for mounting public GitHub repositories in Managed Agents sessions without an `authorization_token`. The change covered public repositories specifically, so don't read it as applying to private ones.

Version 0.125.0 carried a second Managed Agents addition: auto mode tool permissions. That feature was also listed among the changes in version 0.126.0 (2026-09-15), but 0.125.0 was the first release to include it.